A model, the number 1000 and a list with a single user message make up the first request in each SDK example of the Claude API quickstart. Here they are in TypeScript, where `client` is `new Anthropic()`:

```typescript
const message = await client.messages.create({
  model: "claude-opus-5-6",
  max_tokens: 1000,
  messages: [{ role: "user", content: "How do tides work?" }]
});
```

The 1000 is the max-tokens value, and its field name follows the language. C# and Go capitalize it as `MaxTokens`, while TypeScript and Python use `max_tokens`.